**Q: My contract review came back with a clause marked YELLOW. What does that actually mean?**

In the `/review-contract` skill, part of the Legal plugin in Anthropic's knowledge-work-plugins repository, YELLOW means "Negotiate." The skill compares each clause with your organization's playbook, the set of preferred contract terms you have configured. A YELLOW clause falls outside your standard position but stays within a negotiable range. The term is common in the market; it simply isn't what your organization prefers. It needs attention and probably negotiation, but it does not need escalation. That places it between GREEN (acceptable, no negotiation needed) and RED (escalate). The skill does not provide legal advice, so a qualified legal professional should review the classification before you rely on it.